**Q: We count some parts individually and some by the box. I'd expect the pulse day record to add those into one output number for the day. Does it?**

It doesn't. In the claude-for-manufacturing pulse day record, `planned_qty` and `actual_qty` are objects that map each unit to a number, and they are never summed across units. `actual_qty` holds good output. The contract's worked example looks like this:

```yaml
planned_qty: { each: 1530, box12: 520 }
actual_qty: { each: 1502, box12: 509 }
output_provisional: true
```

`planned_qty` is null when the planning export is missing, and `actual_qty` is null when the production export is missing. The required `output_provisional` flag is true when any match behind these totals rests on a normalization that nobody has approved.